# Glossary for planning a Claude Enterprise MCP tunnel migration

**Tunnel page.** Each MCP tunnel in Claude Enterprise has a page under **Organization settings > Tunnels** (https://claude.ai/admin-settings/tunnels). Its **Connect tokens** section, **Beta** badge, **Beta token** and banners show what the tunnel runs.

**Starting point.** This is what the tunnel runs today. It matters when the tunnel is on an unsupported release or needs a later one, because it selects the migration steps. Steps meant for another starting point can cut the tunnel off.

**Beta badge.** The badge is not the marker to choose a path by. When the page shows the banner "This is a beta tunnel", the prompt "Use connect tokens for this tunnel" or a Beta token, let the banner or token pick the path, and go through the checks for upgrading from the research preview first.

**Beta token.** Like the "Use connect tokens for this tunnel" prompt, it appears in two cases: a `3.0.0-alpha` release of the Helm chart, and release 3.0.0 or later that was upgraded from alpha. The two have different upgrade procedures, so the token alone doesn't settle which one applies.

**Release artifacts.** A release has three, all in `us-docker.pkg.dev/anthropic-public-registry`: the Helm chart `charts/tunnel`, the proxy image `images/tunnel-gateway` and the client image `images/tunnel-client`.

**Signature.** Anthropic's release workflow signs all three artifacts. Helm, Argo CD and Docker don't check those signatures, which leaves the check to the operator before each install or upgrade.

**Digest.** This is an identifier that starts with `sha256:`, one for each artifact. Take the three digests and the chart version from the MCP tunnel releases page. Digests read from the registry are unsafe, since older signed releases pass the signature check as well.

**Signing identity.** This is the value given to cosign's `--certificate-identity-regexp` flag. If it changes, the releases page publishes the new one.